**Ending a pilot without deleting the setup**

Carlos ran a Claude Desktop pilot for a school district's office staff. He wants to stop delivering the managed settings for now and needs to tell people what they will see.

In the Admin API's `desktop_config` document, writing `status` as `disabled` stops serving the configuration to users' apps, as if none had been saved. He POSTs it to `https://api.anthropic.com/v1/organizations/desktop_config` together with `config` and `group_settings`, because a write replaces the whole document.

The effect on staff deserves a warning. An app that is running isn't interrupted. At its next launch it shows a **Restart required** prompt, and the **Restart** button returns the device to standard Claude Desktop, signed out. New sign-ins stay in standard Claude Desktop as well. Owners get an email alert because the write changes `status`. Writing `active` later serves the configuration again, and users who clicked **Restart** then have to sign in again.